Dividing 100B characters by 3.5 characters per token gives about 28.6B tokens, the monthly volume Anthropic assumes for a platform sending 1 billion 100-character posts to Claude for moderation. Expressed as 28,600 MTok (million tokens), that volume is estimated at $143,000 USD on Claude Opus 4.8 or Claude Opus 5 and $2,860 USD on Claude Haiku 5.5, though real spending might differ. These amounts are the input token cost of the estimate.